**Two engineers discuss a rejected prompt edit for their Claude agent**

Priya and Tom were running an eval-driven cost-reduction search on an agent built on the Claude API. Tom had submitted a prompt edit meant to stop the agent from repeating lookups.

**Tom:** The bill dropped and the held-out score stayed in band. Why is it marked rejected?

**Priya:** We registered three adoption gates before round 1: quality band, cost margin and mechanism. Any prompt edit, effort cut or model swap needs all three, and yours failed the mechanism gate.

**Tom:** What does that gate check?

**Priya:** Whether the cause you predicted shows up in the measurements. You said the edit removes duplicate lookups, so tool calls should have fallen. They did not move.

**Tom:** Cheaper is cheaper, though.

**Priya:** A cost win with the wrong mechanism is an unexplained confound. Something lowered the bill and we cannot say what, and a win like that will not survive contact with production.

**Tom:** Suppose it had gone the other way, with fewer tool calls and the same cost.

**Priya:** That is also a rejection. A cost tie with the right mechanism is an edit that didn't bite. The cost gate asks for strictly cheaper than the incumbent configuration, beyond the margin we registered, measured at the pricing basis we stated. A tie cannot meet that.

**Tom:** So a passing version shows fewer tool calls, a saving larger than the margin, and a held-out score inside the band.

**Priya:** Yes, all three together.